For an agent to see a CSV from the host machine, the file has to exist in the Files API before the Claude Managed Agents (beta) session that uses it is created. Session creation takes a reference to the stored file, and that reference is `file_id`, listed in `resources` with an optional `mount_path`. In this TypeScript example, `agent` and `envId` stand for an agent and an environment created earlier:

```ts
const file = await client.beta.files.upload({
  file: fs.createReadStream("inventory.csv"),
});

const session = await client.beta.sessions.create({
  agent: agent.id,
  environment_id: envId,
  resources: [
    { type: "file", file_id: file.id, mount_path: "/inventory.csv" }
  ],
});
```